**Reading `error_description` on an `access_denied` redirect**

`error_description` accompanies `access_denied` in Claude Platform OAuth linked billing (beta), and its two texts differ in usefulness:

| Text | Meaning |
| --- | --- |
| `the user declined the request` | Any of four causes: **Cancel**, no organization to offer, the **Who can link** setting, or a person missing from **Test users** on an app that isn't live |
| `the request cannot be approved for this organization` | The selected organization can't approve the app |

The first text can't identify the cause. For the second, ask the person to select another organization.